Per-session production containers on a self-hosted Claude Managed Agents server carry the work item's secret and have no environment key, since that key would grant access to every session in the environment. Worker code that expects to read the environment key doesn't fit this setup. That includes the samples published under "Run the SDK worker inside the sandbox", which can't be used as they are for such containers.